Field technicians using Ingrid's job checklist in Claude on their phones keep hitting "Skip" when they mean "Done." Both are small text links, side by side at the top of the view.

Ingrid's checklist is an MCP App, an interactive interface that appears in a Claude conversation, and on mobile its touch targets need more room. The minimum tap target is 44 x 44pt, per the Apple HIG and Material guidelines. Interactive elements need enough spacing between them to prevent mis-taps. Larger, thumb-friendly buttons are preferred over small text links, and primary actions belong within natural thumb reach, in the lower portion of the screen.

For her checklist, that means turning both links into buttons of at least 44 x 44pt, separating them, and moving "Done," the primary action, toward the lower part of the screen.